**Claude Code: what it does**

Claude Code is Anthropic's coding agent. It works directly on a software project: it reads the repository, makes edits to files, and runs commands. Before it takes an action that is potentially destructive, it stops and asks the developer for confirmation. These abilities work together on a single task. Given a failing test, for example, Claude Code can read the relevant code, propose an edit, and re-run the test suite once the developer approves the change.